**`claude -c`, `--fork-session`, `/clear`, and `/resume`**

These Claude Code controls manage sessions, which are conversations tied to your current directory:

* `claude -c` resumes a session.
* `--fork-session` forks one, preserving its history under a new session ID.
* `/clear` starts a new session without deleting the previous one.
* `/resume` gives access to that stored earlier session.

Sessions can also run in parallel across several terminals.